Someone who belongs to several organizations, or who also uses an individual Claude plan, loses those sessions as well when one Claude Enterprise organization signs them out through the Admin API. The reach is account-wide, yet it is not a lockout, because the person still has their seat and role and can return immediately by signing in. This behavior belongs to the beta endpoint `POST /v1/organizations/users/{user_id}/sign_out`.